**Q: I've just taken over someone else's Google Ads account and want an audit. What does the account health skill in HireOtto Marketing Skills inspect?**

The skill you want is `google-ads-account-health`, part of HireOtto's Marketing Skills plugin in the Claude marketplace. Its audit of a Google Ads account covers eight areas:

- account structure
- campaign settings
- Quality Score
- match types
- negative keywords
- geography
- device performance
- Search visibility

Two other Google Ads skills in the plugin have different purposes: `google-ads-daily-ops` handles daily or short-period operational reviews, and `google-ads-weekly-optimization` reviews mature performance and prioritized optimization candidates.